No `SSL_CERT_FILE` in `.env`, and your own certificate authority to trust? Self-hosted Claude Managed Agents on Docker Compose needs these steps:

1. Put the certificate next to `docker-compose.yml` under the name `ca.pem`.
2. Run `chmod go+r ca.pem`.
3. In `docker-compose.yml`, uncomment the mount to `/etc/cma-server/ca.pem`, repeating it in the `volumes:` list of `cma-server` if that service has its own.
4. Add `SSL_CERT_FILE=/etc/cma-server/ca.pem` to `.env` and restart the server.

Upgrades require copying `ca.pem` and making the `docker-compose.yml` edits again before the new stack starts.